The quote-build skill of Claude for Manufacturing requires two things for each comparable, meaning an earlier job used to check a new price: what made it comparable, and how the new job differs. The skill holds that a comparable presented without its differences is misleading. In its example, the same part at half the quantity, with a different finish and a material market eighteen months older, is not the same job, and the estimator needs those four facts to weigh it.